**Answering a compliance review case in Go**

To reply to a compliance review case on the Anthropic API, a client posts to /v1/compliance/review/cases/{case_id}/respond. With anthropic-sdk-go, the request is carried by an `anthropic.BetaComplianceReviewCaseRespondParams` struct, the case is identified by its ID string, and the result is a pointer to `anthropic.BetaComplianceReviewCase`. The method that does this, in the Go SDK's beta namespace, is `client.Beta.Compliance.Review.Cases.Respond`.

```go
client.Beta.Compliance.Review.Cases.Respond(ctx context.Context, caseID string, params anthropic.BetaComplianceReviewCaseRespondParams) (*anthropic.BetaComplianceReviewCase, error)
```